**The registry-browser workflow**

The `registry-browser` skill of the Legal Builder Hub plugin (anthropics/claude-for-legal) sums up its purpose as "Search, preview, decide." Its workflow for finding community legal skills has five steps:

1. Fetch registry indexes.
2. Search.
3. Present matches.
4. Preview the full `SKILL.md`, the file that defines a skill.
5. Add a registry.

A registry here is a watched collection of skills, either a GitHub repo or a marketplace-style index.